`field_values.json` is the file in which Claude lists the values to enter into a fillable PDF, under FORMS.md of the research-agent pdf skill (anthropics/claude-agent-sdk-demos). Every entry has a `field_id` that must match the ID from `extract_form_field_info.py`, a `description`, a `page` that must match the page in field_info.json, and a `value`:

```
{
  "field_id": "Checkbox12",
  "description": "Checkbox to be checked if the user is 18 or over",
  "page": 1,
  "value": "/On"
}
```

A checkbox is checked by using its `checked_value`, such as "/On". A radio group takes one of the `value` entries in its `radio_options`.